**The sales-assisted path to HIPAA readiness**

Contacting the Anthropic sales team (https://claude.com/contact-sales) is one of two ways to set up HIPAA-ready access to the Claude API. It serves organizations that require a negotiated or custom Business Associate Agreement (BAA). Anthropic does the setup on this path: it executes the BAA and enables HIPAA readiness for the organization. The other path is self-serve enablement in the Claude Console, which eligible organizations can use with Anthropic's standard BAA. Neither path is open to an organization for which Anthropic holds a record that it doesn't process protected health information (PHI).